A Google Calendar entry in your connectors list at claude.ai/customize/connectors/yours, showing no **Connect** button, is the sign that Claude is linked to your calendar. To reach that state, start from the Connectors directory (claude.ai/customize/connectors) and open the Google Calendar page. The button there may be labeled **Connect**, **Connect to Claude**, or **Add**. Select the one you see, then complete the Google sign-in and grant the permissions requested. Team and Enterprise users won't see the Google Calendar connector in their list before an Owner or Primary Owner has enabled it.